**Once I've adopted a Claude API beta, can I stop watching it?**
*I figured a dated name in `anthropic-beta` freezes things. If not, where would I even hear about changes?*

Keep watching, and use the Claude Platform release notes to do it: that's where updates to beta features appear. The date in a beta name indicates when the beta was released. Betas, the features you enable through the `anthropic-beta` header before they join the standard API, remain experimental. They may have breaking changes with notice, be deprecated or removed, carry different rate limits or pricing, or be unavailable in some regions. List the beta names your code sends, and check the release notes for those features.